An infrastructure developer at a nonprofit built a company-branded page where staff enter a short code to log in to Claude Desktop. In testing, the browser opens the identity provider's own device page and skips hers.

Her deployment uses a bootstrap server, the HTTPS endpoint at `bootstrapUrl` that returns per-user configuration. With `bootstrapOidc` unset, the bootstrap sign-in uses a device code on the bootstrap server's own origin. In this device-code mode, Claude Desktop requires `verification_uri` to have the same origin as `bootstrapUrl`, and an address on the identity provider's domain does not meet that rule.

The remedy is to federate behind her own page. She serves the verification page from the `bootstrapUrl` origin, points `verification_uri` at it, and lets that page handle the connection to the identity provider.